Adding `thread` to a Claude Messages API request sets a ceiling of 4 `cache_control` breakpoints for that request. The `thread` field (beta, header `message-threads-2026-08-12`) creates or continues a conversation stored on the server, and breakpoints are the prompt caching markers you choose. A top-level `cache_control` takes one of the four places. A fifth breakpoint makes the API reject the request with a 400 whose error code is `thread_unsupported_request`; the error comes before the model runs, so no tokens are used.